A small studio that makes a gardening-advice app keeps a homemade script that searches its repository for phrases like "step by step", hoping to catch leftovers from older Claude models. The script only matches words it already knows, and it never looks at how the requests are built.

Claude Code ships with the Claude API skill, and that skill has a `prompt-audit` command for this purpose. It is started from a Claude Code session in the project:

```text
$ claude
> /claude-api prompt-audit
```

The command reads both the project's prompts and its request code, then reports what was written for a different model. Covering request code matters: in Anthropic's support-desk example, the top finding was `budget_tokens`, which returns a 400 on Claude Opus 5. The audit is worth running on the current model and again after each model change.